**Briefing: easy misreadings in a Common Room account overview**

A full account overview built with the Common Room plugin's account-research skill draws on scores, research, contacts and activity. The skill gives Claude specific cautions for reading them.

*Scores stay numeric.* The Organization property `leadScores` supplies `{scoreId, score, percentile}` per configured score, and Claude must report the raw score or percentile, never a label. Among the RoomieAI research answers in `researchResults`, each tagged with a `promptName`, the one marked by `isPrimaryPrompt` is the primary account summary.

*Not every lead score belongs to contacts.* Contacts come from a commonroom_list_objects call on Contact with `companyWebsite` `eq` the domain, limited to 5–10 and requesting `title`, `leadScores`, `jobChangeDate`, `previousCompany` and `recentActivities`. The sort is a contact lead score (`ls_*`) descending if the workspace has one, or `latest_activity` if it does not. Organization scores also appear in the LeadScore list, so Claude checks that list.

*The contact list does not show departures.* It returns current employees only. A recent `jobChangeDate` marks a new arrival to flag. To catch people who left, Claude takes any entry in the Organization's `topContacts` property that the query omitted and fetches its `currentCompany`. Those now at a different company are flagged as departed, and a former champion matters most.

*A new role is not always an exit.* Recent activity comes from commonroom_list_objects on Activity with `organizationId`, sorted by `activityTime` descending, limit 15. An `EmploymentStarted` entry means a contact took a new role. Where the earlier role at the account lacks a `finishedAt`, it may be a side role rather than a departure, and Claude should state which one the data shows.